The extension trigger is the one upward move in the model × effort cost walk, an eval-driven search over a grid of Claude model tiers (rows) and effort levels. The extension tier is the frontier tier held above the grid. The trigger fires when the top row's low-effort cell fails the quality floor and that row's passing cells price near the extension tier; the extension's low-effort cell is then probed before the walk stops. It is also the only recovery path for a tier that the cost-plausibility screen wrongly excluded. That tier's cost is projected from an effort-matched token profile.